Zoom OAuth error 4706 comes with either of two messages, per the OAuth error reference in the Zoom plugin for Claude. "Client ID or client secret is missing." indicates that the credentials are absent from the header or from the request parameter, so the developer should verify that they are entered correctly in the header or request parameter. "Missing grant type." indicates that the grant type, which OAuth requires, is not in the header; the guidance is to verify that it has been entered there.